The main Zoom MCP server, one of the servers bundled with the Zoom plugin for Claude, exposes four tools according to the plugin's tool reference:

```
get_meeting_assets
search_meetings
get_recording_resource
recordings_list
```

`search_meetings` performs semantic meeting discovery, and `get_meeting_assets` gathers the artifacts of one meeting. `recordings_list` lists a user's cloud recordings, while `get_recording_resource` retrieves recording-oriented assets for a specific meeting.